**Q: I want to push SQL snippets and some math into a Notion page. Which block types handle those, and what goes in them?**

Snippets go in a `code` block and math goes in an `equation` block. As described in the Notion API reference in the notion-api skill of Anthropic's claude-tag-plugins repository, `code` takes `{rich_text, language, caption}`. Values for `language` include `bash`, `python`, `javascript`, `json`, `sql` and `plain text`, plus about 60 more. The `equation` block takes `{expression}`, and the expression is written in KaTeX. To append the SQL snippet, send `type` with the matching payload key:

```json
{"type": "code", "code": {"rich_text": [{"text": {"content": "SELECT 1"}}], "language": "sql"}}
```